More than $270M raised and more than $100M in ARR (annual recurring revenue) were the growth figures given in an October 5, 2026 company profile on claude.com, part of Anthropic's "How startups build with Claude" series. The customers it mentioned included United Airlines, CVS Health, and Marriott. The company, led at that date by CEO Ping Wu and dating from 2017, was Cresta, maker of the Conductor agent builder.